**A second route when WSL2 can't see WebStorm**

Lena, a front-end freelancer, runs Claude Code in WSL2 and edits in WebStorm on Windows 11. `/ide` answers "No available IDEs detected". She would rather edit one configuration file than work out subnets for a firewall rule.

Switching WSL2 to mirrored networking is the alternative fix for this problem. She adds these lines to `.wslconfig` in her Windows user directory:

```ini
[wsl2]
networkingMode=mirrored
```

Then she restarts WSL from PowerShell:

```powershell
wsl --shutdown
```

Mirrored networking requires Windows 11 22H2 or later. On her old Windows 10 laptop she would use the Windows Firewall rule that allows WSL2 traffic instead. That rule is also the recommended fix in general, because it keeps the existing WSL2 networking mode.